The tests for accepting grants include one with another audience, and a Keycloak administrator covers it with a single kind of edit. When Keycloak is the authorization server for workload authorization grants signed by a self-hosted Claude Managed Agents deployment, a tool call must leave `did not accept` in its session's deployment log once the scopes' mappers no longer hold the MCP server's real URL. The edit that covers it is changing the MCP server's URL in the mapper of every scope.